Plugins API code that assumes the newest version of a plugin is the served one needs updating. Anthropic announced the reason on December 18, 2026: a Git-synced update to an organization-owned plugin could now wait for its content scan, with members keeping the version they already have. During that wait, the newest version and the served version (the one members have) can differ. The change reaches organizations gradually.